A VP of engineering must justify putting AI agents in his alerts channel. His board wants a number, and his engineers want a reason to trust what the agents do.

Insight Health's experience, reported in Anthropic's September 2026 article, speaks to both. Since Claude Tag (beta), which brings Claude into Slack, went live there, 97% of alerts in the company's critical alert channel had closed without an engineer having to step in. Claude Tag worked alongside Zeus, an agent Insight Health built. On trust, co-founder and CTO Saran Siva pointed to visibility: "Everyone in the Slack channel sees both agents' reasoning and how they divide the work." He added, "That transparency builds trust and teaches the team how to get the most value out of the agents." The 97% figure describes that one channel at that one company.